**If I put a bad entry in `input_examples`, the API rejects the request, right? So I can skip checking them on my side?**

Don't rely on that. `input_examples` is the optional array of sample inputs on a Claude API tool definition, and every entry has to be valid against the tool's `input_schema`, the JSON Schema object that defines its parameters. Usually an invalid example does produce a 400 error.

The check isn't always run, though. In some cases, for instance when the schema contains a `pattern`, the Claude API skips validation, the request goes through, and the invalid example reaches Claude. A request that succeeds therefore doesn't prove that the examples are correct. Validate each one against `input_schema` yourself before sending it.